`programs.cyber` in a Claude API `UserProfile` object gives the profile's standing in Anthropic's Cyber Verification Program. Its value is `null` when the profile has no status in the program. The full answer comes only from retrieving the profile: a list response or an update response can show `null`, or a status other than `active`, for a profile that reads `active` on retrieval. The parent `programs` field is returned when no user-profiles beta header is sent, and is absent under `user-profiles-2026-09-04` and earlier beta headers.